A ban and a restriction differ in how far they reach and whether they end. Anthropic can place either on a Claude Platform user profile, the record for one of your end customers. Under a ban, Anthropic has stopped serving the end customer where the ban applies and has no plan to serve them there again. A ban carries no end date, and the end customer can't clear it. A restriction only limits how Anthropic serves the end customer until it ends, so some requests might still go through.